A backend engineer learning document search after work has run his first query against a sample report and wants known results to compare with his own output.

The retrieval-augmented generation (RAG) lesson in the Claude Academy course "Building with the Claude API" provides them. It searches `report.md`, a fictional report, using the course's Python helper and vector store:

```python
user_embedding = generate_embedding("What did the software engineering dept do last year?")
results = store.search(user_embedding, 2)
```

The example returns two chunks. "Section 2: Software Engineering" has a cosine distance of 0.71 and is the closest match. The Methodology section has a distance of 0.72 and is second closest. Cosine distance measures how far apart two embeddings (numeric representations of text) are, and lower values indicate higher similarity, which makes Section 2 the most relevant chunk.